**Q: Does sending a PDF to Claude qualify for zero data retention, or is that limited to plain text prompts?**

It qualifies. PDF support on Claude Platform has a status of eligible for zero data retention (ZDR). One qualifier comes with that status: restrictions apply to Covered Models, so check whether the model you plan to call falls in that group before relying on the eligibility.

The applicable endpoint is `/v1/messages`, the Messages API endpoint where you send a PDF in a `document` content block. HIPAA eligibility for PDF support is a separate item with its own condition, since it covers PDFs sent inline through the Messages API and excludes the Files API.